The five-minute freshness check in the SDK's `client.beta.webhooks.unwrap()` rejects Claude Managed Agents webhook payloads more than about five minutes old. Retries pass it because the `webhook-timestamp` header gets a new value on each delivery attempt. That header therefore times the attempt, not the event. The moment the event occurred is the payload's `created_at`:

```json
{
  "type": "event",
  "id": "whe_9d5c1f7e...",
  "created_at": "2026-03-18T14:05:22Z"
}
```

The `data` object is omitted from this excerpt of the envelope.